**`local_tunnel_client: true` and the rest of the tunnel proxy config**

`local_tunnel_client: true` makes the proxy of a Claude Enterprise MCP tunnel (`mcp-proxy`) refuse unknown keys in its config file. It's one of the values in the reference `config/mcp-proxy.yaml` for Docker Compose, shown here in full. Replace the routes with your own and narrow `allowed_ips` to cover just your servers.

```yaml
listen_addr: ":8080"
log_level: info
shutdown_timeout: 30s
local_tunnel_client: true
tls:
  cert_file: /data/tls.crt
  key_file: /data/tls.key
routes:
  docs: http://docs-mcp.example.corp:8080
  search: http://10.0.12.7:9000
upstream:
  allowed_ips:
    - 10.0.0.0/8
```